**What exactly is the iOS Simulator pane in Claude Code Desktop? Is it just a screenshot viewer?**

It's a live view. The iOS Simulator pane, a public beta feature of Claude Code Desktop on macOS, shows your app running in Apple's iOS Simulator right beside your conversation with Claude, and it streams the simulated device's screen as things happen. You can use it in two ways. One is to watch while Claude runs and tests your app. The other is to tap through the app yourself, and Claude keeps working while you do, so you don't have to wait for a task to finish before you try a screen.